**A Google Slides chart that starts abruptly in October 2026**

An event-planning company charts Claude use per app. Google Slides shows almost nothing until early October 2026, and a few older conversations change category between refreshes.

The chart reads `product_surface` on local sessions, the conversations on users' machines that the Compliance API returns to Claude Enterprise organizations. The API started recording `office_agents/google_docs`, `office_agents/google_sheets`, and `office_agents/google_slides` on October 5, 2026. A Google add-in session whose latest activity fell on or before that date can show plain `office_agents`.

The value is taken from the session's most recent activity, so it can change. When a planner reopens an old Slides conversation and works in it, the session switches to `office_agents/google_slides`. The chart should overwrite the stored value on every refresh, matching on the session `id`.